A strategy director at a flight-booking site is drafting a roadmap. She worries that a chat window is a short-lived format, and that software buying on customers' behalf will start arriving at the site.

The authors of Anthropic's guide to the anatomy of effective commerce agents forecast in September 2026 that their architecture will outlast the chat panel. The same agent can work over voice, and it can proactively act on a fare drop before the user asks. For a team that already has the evals and the tools, they call those presentation-layer projects.

Further out, they expect some storefront traffic to come from agents that shop on behalf of users. They say the provenance, staging, and approval rules that keep a company's own agent in bounds will let it open its tools to those agents safely.